**Q: Within the "Needs you" list from the Small Business plugin's inbox-manager, are the newest emails on top?**

They aren't ordered that way. The inbox-manager skill in Anthropic's Small Business plugin tells Claude to rank "Needs you" items, meaning the mail the owner must personally act on, by consequence and not by arrival time. The test question is what happens if the item is missed for 24 hours. The triage rules illustrate this with two emails: a license lapsing on Friday and a vendor question that arrived an hour ago. The license goes higher, even though the vendor's email is the newer one.